The job you want done decides which Voyage AI method to use. Ordering a list of documents by relevance to a query is a reranker's job and goes through `rerank()`. Producing chunk-level vectors that keep the context of the whole document calls for `contextualized_embed()`. Vectorizing text interleaved with images requires `multimodal_embed()`. Plain text, whether handled by a general-purpose or a domain-specific text model, uses `embed()`. Together these cover the embedding models and rerankers that Voyage AI by MongoDB offers.